Checking a bibliography often means turning a reference written as author, journal, year, volume and page into a database record, or translating one kind of article identifier into another. In Claude, a request such as "Find the PubMed entry for this reference from my bibliography" can lead to the article's PubMed ID, and a PMID, PMC ID or DOI can be converted into either of the other two formats. Citation matching and ID conversion are both features of the PubMed connector.